Designing tiles for an online cooking school, Aiko needs to know what she can show for each person in a class: a name, a picture, a badge for whoever runs the session, and icons for camera and microphone.

The `Participant` object in the Zoom Video SDK for Web, which arrives in events such as `user-added`, holds these values. `userId` is a number and `displayName` is a string. `avatar` is an optional string, so it may be missing. Four booleans follow: `isHost`, `isManager`, `bVideoOn` and `muted`. The object has further properties beyond these.

```typescript
interface Participant {
  userId: number;
  displayName: string;
  avatar?: string;
  isHost: boolean;
  isManager: boolean;
  bVideoOn: boolean;
  muted: boolean;
  // ... more properties
}
```

Aiko draws a placeholder when `avatar` is absent, a badge from `isHost`, and the camera and microphone icons from `bVideoOn` and `muted`.